A firmware developer's office network blocks `api.anthropic.com`. Whenever Claude tries to read a vendor's documentation page during a coding session, the fetch is refused, although the site opens in his own browser.

In Code sessions of Claude Desktop on third-party (3P), Claude Code's Web Fetch tool, which retrieves the contents of a URL, runs a domain check first. It asks `api.anthropic.com` whether the domain is on Anthropic's blocklist, and it refuses the fetch when that lookup can't complete. Tasks don't perform the lookup. His administrator sets `skipWebFetchPreflight` to `true`, a key that requires Claude Desktop 1.37937.0 or later. The same setting fits organizations whose devices can reach that host but that don't want fetched hostnames sent to it.